Sales reps at a software vendor link their work laptops to Claude and then continue tasks from phones and other browsers. Their IT lead, Yusuf, wants a check before any unfamiliar phone or tablet can reach one of those laptops.

Require Trusted Devices, in Organization settings, provides that check. It is one of the admin settings that apply to the new unified Claude experience, which Enterprise admins see as Chat and Cowork unified. The setting requires members to verify each new device before it can connect remotely to Claude on their computer. A rep with a new phone verifies it first and can then connect.

This differs from the Computer access setting, which when off stops web, mobile, and scheduled tasks from using a linked computer at all. Yusuf wants remote use to continue with verification, so Require Trusted Devices fits.